**Q: Zoom Meeting SDK, macOS. Check auth and roles before trying host actions, correct?**

Correct, according to the partner-built Zoom plugin for Claude in Anthropic's `knowledge-work-plugins` repository. Its practical guidance for the Zoom Meeting SDK on macOS reads: "Confirm auth/signature and role alignment before host actions." Two things get confirmed first, namely the authentication and signature and the alignment of the role, and host actions follow only afterward. This line is in `skills/meeting-sdk/references/macos.md`. The same file names handling start/join flows with host privileges as one of the common question patterns for macOS, and it sends macOS Meeting SDK questions to `../macos/SKILL.md` as the starting point.